**Automatic cache lookup in multi-turn Claude prompt caching**

Claude prompt caching in the Messages API performs its own lookup for follow-up messages: the system finds the longest sequence of blocks that was previously cached and uses it. In the explicit-breakpoint conversation pattern, the `cache_control` marker moves to the newest message on each turn, so blocks marked on an earlier turn aren't marked again. Those blocks remain usable. With the default 5-minute cache, a request that arrives within 5 minutes reads them from the cache and also refreshes their lifetime.